Release notes at a chip-design company claim that every plugin was tested before import into Claude Enterprise. A reviewer doubts it, because two plugins in the collection point at code kept on a Git host that is not GitHub.

The reviewer is right. Marketplace validation in the Plugins API (`validate_repository` and `validate_archive`) does not fetch plugin sources on hosts other than GitHub. Such a plugin normally receives a warning with the code `marketplace_validate_source_not_checked`, and it is checked when the marketplace actually synchronizes.

Warnings do not turn the report's `valid` field to `false`, so a passing report can include plugins whose sources went unread. The release tooling should scan `plugin_warnings` for that `error_code`, label those plugins as unchecked, and look at the marketplace's `sync_status` after the real synchronization. Validation calls use an Enterprise Admin API key with `read:plugins` or `write:plugins`.